`x-api-key` is the legacy header for sending a Developer API key on a direct HTTP request to the Claude API. It is an alternative to the `Authorization` header, which carries the key after the word `Bearer`. A request must send only one of these two headers. The `Authorization` form of a call to the Messages endpoint is shown here, along with the version and content type headers:

```http
POST /v1/messages
Authorization: Bearer YOUR_API_KEY
anthropic-version: 2026-10-21
content-type: application/json
```